`deny` appears in two places when Claude Managed Agents refuses a call to a custom tool (a tool that the client runs). As the `evaluated_permission` of an `agent.custom_tool_use` event, it means that the server answers the call itself and the client sends nothing. As the `result` of a `user.tool_confirmation`, it is the client's refusal of a call that arrived with `"ask"`. In both cases the tool is not run and no `user.custom_tool_result` is sent. The second case in the TypeScript SDK (beta namespace):

```typescript
await client.beta.sessions.events.send(session.id, {
  events: [{ type: "user.tool_confirmation", tool_use_id: event.id, result: "deny" }],
});
```